On an unreliable network, a long Claude API request that depends on one unbroken connection is exposed to any interruption. Checking back for results by polling removes the need to hold that connection for the whole time. On Claude Platform, this polling approach is provided by the Message Batches API, which can help you manage network risk for long-running work.